**Q: Honestly, I love how fast parallel runs finish in Claude Managed Agents. Any downside to having my research agent use one for every request, even small lookups?**

The downside is cost. A dynamic workflow run in Claude Managed Agents (beta) puts multiple agents to work, and every one of those agents uses tokens. For a lookup the main agent could finish alone, those extra tokens are spent on a task that didn't need a run.

So don't write a blanket rule such as "always use a workflow run" in the `system` prompt. Keep runs for tasks that need them: work with many pieces, parallel work, or a long task that should finish sooner. Tell the agent which small requests to handle itself. Because run agents consume tokens, also set a session budget whenever workflows are on.